**The `ANTHROPIC_DEFAULT_*_MODEL` variables**

The `ANTHROPIC_DEFAULT_*_MODEL` variables set which model each Claude Code alias resolves to. An alias is a short name such as `opus` or `sonnet`, and `ANTHROPIC_DEFAULT_OPUS_MODEL` is one example of the family. Alias targets are built into each Claude Code version and can change on upgrade without an error, so these variables let an administrator keep alias resolution constant from release to release. They differ from `ANTHROPIC_DEFAULT_MODEL`, which sets the model new sessions start on and requires v2.1.236 or later.